**The "Brief ready" card and a normal research turn**

The **Brief ready** card is the last thing a successful research turn shows in Anthropic's Chat SDK × Managed Agents quickstart. It carries the turn's stats and a link to the session trace, and it appears alongside a collapsed trace of the tool calls. Three stages precede it. An acknowledgment arrives within seconds, the activity feed fills with searches for one to three minutes, and then the brief types itself out.